A real estate broker agreed to let Claude read her leads and nothing more. She wants to be sure no ability to erase records came along with it. The build-connector skill in Anthropic's small-business plugin sets a fixed routine for this, applied every time a Zapier action is enabled.

After `enable_zapier_action`, Claude calls `inspect_zapier_actions` to read back what is actually on. It then calls `disable_zapier_action` for everything the approved scope didn't name. The routine is needed because enabling one action can switch on a related bundle, and an enable call naming no action turns on all of them. The goal is a shipped list that matches the approved scope exactly. In the skill's words, an owner who approved read-only lead pulls "must not end up with a live delete action they never heard about."